**How `handleBotNotification` and `handleButtonClick` respond**

`handleBotNotification` and `handleButtonClick`, two functions in the Zoom plugin's Team Chat chatbot example (anthropics/knowledge-work-plugins), share one pattern. Each sends Zoom an HTTP 200 response immediately, then processes the command or click asynchronously inside a try/catch. Since the response has already gone out, a failure is only logged.

```javascript
// Respond immediately
res.status(200).json({ success: true });

// Process command asynchronously
try {
  // route the command and send the reply
} catch (error) {
  console.error('Error processing command:', error);
}
```